**Frontend and backend of the Claude Financial Data Analyst compared**

The Claude Financial Data Analyst is a quickstart application from Anthropic's claude-quickstarts repository that lets users analyze financial data in a chat with interactive charts. Its README divides the technology stack into a frontend and a backend.

| Layer | Technologies |
|---|---|
| Frontend | Next.js 14, React, TailwindCSS, Shadcn/ui components, Recharts, PDF.js |
| Backend | Next.js API Routes, Edge Runtime, Anthropic TypeScript SDK (`@anthropic-ai/sdk` v1.x) |

Next.js appears on both sides. The frontend is built on version 14 of it, and the backend uses its API Routes.

The frontend list is the longer one, and two of its libraries have stated jobs. Recharts handles data visualization, and PDF.js handles PDF processing. React, TailwindCSS and the Shadcn/ui components make up the rest of that layer.

The backend list has three entries. Besides API Routes it names the Edge Runtime and the Anthropic TypeScript SDK, whose package is `@anthropic-ai/sdk` in the v1.x series. The models behind the application's data analysis are Claude Haiku 4.5 and Claude Sonnet 5.5.

One backend choice sets a requirement for the developer's machine. Version 1 of `@anthropic-ai/sdk` requires Node.js 20 or later, so the quickstart lists Node.js 20+ as a prerequisite. The only other prerequisite listed is a Claude API key, needed for the Claude integration.